Two founders run a small transit app that answers riders' questions from images of dense metro maps. Claude Fable 5.1 sometimes misses details around busy interchanges. They have read that the model does best as an agent with a container holding the raw images plus libraries such as PIL and OpenCV, but neither has time to operate containers.

A lighter option exists. When a container is too much overhead, giving Claude Fable 5.1 an image-cropping tool alone also helps. The tool returns a chosen region of the image, cropped and enlarged, so the model can examine an interchange in more depth. The agent-with-container setup remains the way to get the full benefit. A working tool definition is in the crop tool recipe at https://platform.claude.com/cookbook/multimodal-crop-tool.